Routing Claude Code through an LLM gateway, a cloud provider, or a custom base URL still works under the unified HIPAA configuration on Claude Enterprise plans, but it sits outside the Business Associate Agreement (BAA). The same holds for the VS Code and JetBrains extensions, and for a Claude Console API key unless its Console organization has zero data retention (ZDR). Protected health information (PHI) must stay out of all of these. For covered terminal use, a member signs in to Claude Code with a Claude Enterprise account over a direct connection to Anthropic.